**Four quarterly extracts become one comparison table**

Net sales of $117,154M, $94,836M, $81,797M and $89,498M came from four separate Apple statements for fiscal 2023, extracted by Claude Haiku 5.5 sub-agents (helper models that read the PDFs). The final answer put them in one table, with the change from the previous quarter and the change from the same quarter a year earlier, which ran −5.5%, −2.5%, −1.4% and −0.7%. It also observed that their sum matches the reported annual figure, $383,285M, exactly. Claude Opus 5.5 wrote that analysis during the sample run of the March 13, 2024 Claude Cookbook recipe "Using Haiku as a sub-agent."